**Showing input and output before running a slash command**

A Claude Code slash command can explain itself by demonstration. A sample `/transform` command states its purpose in one line under "What This Does", then gives Input, Command and Output for a JSON to YAML conversion and a CSV to JSON conversion. Its third example adds flags:

```markdown
### Example 3: With Options
**Command:** `/transform data.json yaml --pretty --sort-keys`

**Result:** Formatted YAML with sorted keys
```

The user's file (`$1`) and format (`$2`) are handled after all the examples. This examples-first ordering is called "Example-Driven Documentation" in `documentation-patterns.md`, from the command-development skill of Anthropic's plugin-dev plugin.